**The `/verify` command in Claude Code**

`/verify` is a Claude Code command that checks a finished change against the running app. You run it once the change is complete:

```text
/verify
```

It belongs with the broader practice of giving Claude Code a way to check its own work. Asking Claude Code to run, test, compare, or verify inside a prompt makes it iterate on the task, and `/verify` covers the check of the completed change against the app while it runs.